**I was signed in to Claude Code yesterday, and today it wants me to log in all over again. This keeps happening. Is something broken?**

A repeat login prompt after a session may simply mean your OAuth token expired. That token is the credential Claude Code saved when you signed in through the browser. To re-authenticate, run this at the Claude Code prompt:

```text
/login
```

Since you're seeing it frequently, check that your system clock is accurate. Token validation depends on correct timestamps, so a wrong clock is worth ruling out. If the clock is right and you keep seeing `Login expired`, look at what else uses your saved login, such as a copy on another machine or a program other than Claude Code.